The operations coordinator of an online course wants attendance recorded automatically from the notifications that Zoom sends to her team's server. Her developer comes back with three doubts and worries that they are unusual.

They match the common forum questions about Zoom webhooks, the event notifications in question, according to the rest-api skill of the partner-built Zoom plugin in Anthropic's knowledge-work-plugins repository. Its checklist lists three common asks:

- verification, meaning CRC or event verification
- "which event proves the user actually joined?"
- limiting events to subsets of users

For attendance, the second ask is the central one, and the third applies if only some users are of interest. The skill's answer pattern for webhook questions recommends an event-driven architecture over polling and calls for showing the signature/verification steps and typical pitfalls.